Iteration Mode of the data-context-extractor skill, in Anthropic's Data Analyst plugin, is for users who have a skill but need to add context. Claude first asks for the existing skill as a zip or folder upload, or locates it in the session, and reads its SKILL.md and reference files. Next it asks, "What domain or topic needs more context? What queries are failing or producing wrong results?" Common gaps are a new data domain (marketing, finance, product), missing metric definitions, undocumented table relationships and new terminology.